**Getting off to a good start with Claude Code**

Context compounds, so the sooner Claude Code has read your project, the more that context pays off. That is the reason to run `/init` early. A second starting habit concerns changes that span several files, where you want to see a full proposal before a single file moves. For those tasks, begin in plan mode, the permission mode reached by cycling with Shift+Tab, where nothing changes until you approve.